**Q: What's the right way to word a system message that comes directly after tool results on Claude Opus 5.6?**

Begin it with a line that introduces the text that follows. In that position, Claude Opus 5.6 might ignore content such as a decision or a handoff note, and the request still succeeds, so no error tells you it was missed.

For example, rather than sending only the decision, put an introductory line first:

```text
The following is the reviewer's decision on this task:
Use the second option and skip the first.
```

The wording above is only an illustration. What matters is that the system message opens by introducing the decision or note.